**Unlisted tools in a Claude for Government connector**

An unlisted tool is one that the administrator has not put in a Claude for Government connector's **Tool policy**. On Claude Desktop it has no rule from the organization: the policy neither blocks it nor makes it ask first. The member's own choices decide whether Claude asks before using it, and those choices can include lasting approval. An administrator who wants to take the organization's rule off a listed tool removes that tool's row.